The JSON Schema keywords `pattern` and `default` fail when the Anthropic Java SDK inspects a schema generated from a tool class. That rejection comes from the SDK's own rules, which approximate the Claude API's supported JSON Schema subset without matching it exactly. The inspection is the SDK's local tool schema validation, on by default in the class-based `addTool()` method of the beta `MessageCreateParams` builder.